**Network and clock needs of a Claude Code self-hosted runner host**

*Q: Outbound traffic is locked down on our host. What has to be reachable to get a first self-hosted runner going?*

To install and start a runner for a Claude Code self-hosted environment (public beta, Team and Enterprise plans), allow outbound HTTPS from the host to:

- `api.anthropic.com`
- `claude.ai` and the download hosts it redirects to, for the install step
- your git host, for cloning the repository

Those are the destinations for a first setup; Claude Code's network requirements table for self-hosted environments has the full list.

The runner, which executes cloud sessions on your infrastructure, also needs a host clock that is synchronized to real time. NTP is one way to keep it synchronized.